**Can a subagent in Claude Managed Agents have subagents of its own?**

It can't. Multiagent sessions (beta, header `managed-agents-2026-04-01`) allow exactly one level of delegation: a coordinator hands work to the agents on its roster, and the chain stops there. Concretely, an agent you put in `subagents.predefined_agents` must not have its own `multiagent` field, which is the top-level field on `agents.create()` that declares a roster.

Say you have a testing agent that delegates to a unit-test writer and an integration-test writer. That agent can't be rostered under an engineering lead. Flatten the design instead: list both writers directly on the lead's roster, which takes up to 20 entries, and describe in the lead's `system` prompt which work goes to each.